**To forecast spend on Claude Sonnet 5, can I multiply last month's token totals by the listed rate and call it done?**

That would likely come out low, because the token totals themselves change. Claude Sonnet 5 (`claude-sonnet-5`), launched June 30, 2026, used a new tokenizer that produced approximately 30% more tokens for the same text. As a rough illustration, text that counted as 100,000 tokens before would land near 130,000. The exact increase depended on the content and the shape of the workload, so treat 30% as an approximation for your traffic.

The rate is the simpler half. Claude Sonnet 5 launched at $2 / $10 USD per MTok (million tokens). That was introductory pricing at launch, and it was made the standard price on August 10, 2026.